**Comparison: grouping plugins, skills and projects in Claude organization analytics**

Claude's organization Analytics API defines a separate group-by type for each kind of activity. A group-by type lists the dimensions along which that activity can be split. The types for plugins, skills and chat projects compare as follows.

| Activity | Group-by type | `"product"` | `"rbac_group_id"` | `"user_id"` |
|---|---|---|---|---|
| Plugins | `AnalyticsPluginGroupBy` | yes | yes | yes |
| Skills | `AnalyticsSkillGroupBy` | yes | yes | yes |
| Chat projects | `AnalyticsProjectGroupBy` | no | yes | yes |

Plugins and skills accept the same three dimensions. Chat projects accept two: `"rbac_group_id"` and `"user_id"`. The object that describes projects, `AnalyticsProjectActivity`, holds per-project activity data for a given day, and `"product"` is not among its grouping options.

The `product` dimension has a restriction on the plugin endpoint. When plugin activity is requested with `group_by[]=product`, the values there are limited to `cowork`, `claude_code` and `chat_cowork_unified`.

For skills, the base object is `AnalyticsSkillActivity`, which holds per-skill activity data for a given day. Product-specific objects describe a single skill on a given day in one product. `AnalyticsSkillChatMetrics` covers Claude.ai, `AnalyticsSkillClaudeCodeMetrics` covers Claude Code, and `AnalyticsSkillCoworkMetrics` covers Cowork.

An analyst comparing adoption by RBAC group can therefore use `rbac_group_id` for all three kinds of activity, while a per-product comparison is available for plugins and skills but not for chat projects.